Scores from an eval are only as dependable as the grader behind them, and a judge that was sound when a Claude application's eval was built can drift later. Maintenance therefore has to cover the grading side as well as the test cases. When drift shows up, the judge gets re-calibrated. That step belongs to the practice of treating the eval as a living suite, alongside adding cases for newly seen production failures and toughening items that have saturated.